A property manager has Claude check a utility account that asks for a password and a temporary code at sign-in. Afterwards he asks himself what Claude learned along the way, and whether the password is now sitting in the conversation.

He used 1Password for Claude, the beta integration in which 1Password fills stored logins on the page during Claude's browser tasks. With it, Claude can see which login it used to complete the task. It can't see his passwords, his one-time codes, or the contents of his 1Password vault. The password and any one-time code never enter Claude's context, Claude's memory, or Anthropic's systems.

The integration is available on paid Claude plans (Pro, Max, Ultra, Team, Enterprise) with Claude Desktop on macOS, and it requires Claude in Chrome. Team and Enterprise plans have it off by default.